**`iss` and `agent_id` in a workload authorization grant**

The `iss` and `agent_id` claims, read together, name the agent behind a workload authorization grant, the JWT that a self-hosted Claude Managed Agents deployment trades for an access token. The authorization server accepts the pair only when it matches an agent that the deployment's operator listed for that server. The `sub` claim is no substitute, because it can change, and neither is any claim that agents share.